Reviewing a config change, a security engineer named Yusuf sees that a colleague wants far more sign-in code attempts allowed per address on the company's Claude apps gateway. He wonders whether that lets someone try codes until one matches another person's sign-in.

His concern points at the right setting. In the gateway's `rate_limits`, `device_verify` caps code submissions per client IP address, 10 every 10 minutes by default. It is what stops someone from guessing another developer's sign-in code, so it should be raised only as far as the rollout estimate needs.

A properly sized increase is still workable. Even at a limit of 1,000 per 10 minutes, guessing stays impractical, because a code is 8 characters from a 20-character alphabet and expires after 10 minutes. Yusuf can ask for the estimate behind the number and approve a `max` that matches it.